Mei, an admin at an engineering firm that has moved to Claude Desktop on 3P (Claude Desktop with inference on a third-party provider), wants old conversations cleared from Claude Enterprise sooner, without asking people to delete chats by hand.

She can shorten the organization's custom data retention period, down to a minimum of 30 days. Timing matters: anything outside the new period is scheduled for permanent deletion as soon as she saves, so the final organization and audit log exports must be finished first. The setting also has gaps. It doesn't cover the memory of users who have already been removed, chats in projects follow the project retention period instead, and artifacts published with a public link aren't deleted.